**Q: I've wired up plenty of MCP tools. For Zoom's `create_file_with_content`, I take it I always have to specify a destination folder?**

The folder is optional. In the "Create a Zoom Doc" example from the zoom-mcp skill of the partner-built Zoom plugin (Anthropic's knowledge-work-plugins repository), `parent_id` is listed as an optional parameter that places the document under a specific folder or parent object. The example's own call leaves it out and passes only `file_name` and `content`, with the content written as Markdown text:

```text
create_file_with_content
  file_name: "Q1 Planning — Action Items"
  content: "# Action Items\n\n- Owner: ..."
```

Add `parent_id` when you want the new Zoom Doc placed under a particular folder or parent. The tool is one of the two official documented tools for the `zoom-docs-mcp` server.